Take a turn on Claude Opus 5.6 with four tool calls, where the model reasons after the first result. That reasoning is charged as output when it is produced. For the remainder of the turn, the same reasoning is charged as input. Any later round follows the same pattern: output first, input afterward. This is how billing works for interleaved thinking, the part of adaptive thinking that lets Claude think between tool calls instead of only at the start of its turn.